**One of our teams runs on AWS and another on Google Cloud. Does Claude Academy have training for using Claude through each provider?**

Each provider has its own course. The AWS team wants "Claude with Amazon Bedrock" (65 lessons, 8 quizzes, 8 hours), which covers integrating and deploying Claude through Amazon Bedrock, including API implementation and production-ready applications on AWS. The other team wants "Claude on Google Cloud" (66 lessons, 9 quizzes, 8.5 hours), which covers working with Anthropic models through Google Cloud's Agent Platform, including setup, prompting and production deployment patterns. Tool use, RAG and agents appear in both Claude Academy courses.